**Q: I'm new to product work and about to try the competitive-brief skill. What should I have ready before Claude starts digging?**

Have answers to three questions, because the scoping step of the competitive-brief skill in Anthropic's product-management plugin tells Claude to ask them first. The first is the target: which specific competitor or competitors to analyze, or which feature area to compare across competitors. The second is the focus, with five options listed: full product comparison, a specific feature area, pricing/packaging, go-to-market, or positioning. The third is context, meaning the decision the brief will inform. The skill's examples of that decision are product strategy, sales enablement, investor/board materials and feature prioritization. Research begins only in the following step of the workflow.